**Why is there an `ls` in front of `docker compose down` in our upgrade notes?**

*I inherited a runbook for self-hosted Claude Managed Agents and that line looks like leftover debugging.*

It's a deliberate check. The line confirms that the new release's `.env` file exists before the old Docker Compose stack is stopped:

```bash
ls "<new-directory>/.env" && docker compose down
```

Because of the `&&`, the old stack is stopped only if `ls` finds the file. Run the line from the old Compose directory, and replace `<new-directory>` with the full path of the `compose` directory in the new archive. Never add `-v` to `docker compose down`, because that option deletes your database.